A security engineer who wants proof of which parties touch the company's storage and encryption key can get it from the company's own logs. For the Amazon S3 bucket, that means AWS CloudTrail, and for the customer-managed key it means the key's audit log. Finding a caller beyond the expected ones is a reason to get in touch with the Anthropic account team. This is how you check who reaches your bucket and key under Enterprise Frontier Safeguards, which is in beta on Claude Platform.